**Editing a shared assistant and changing it back**

Once a quarter, a school-timetabling product needs its scheduling assistant to follow different instructions for exam week. The developer's workaround is to update the shared definition, launch the job, and then restore the old wording by hand.

Claude Managed Agents has a direct route for this. An agent's `model`, `system` and `tools` are set on the agent object, and a session (one run of that agent) can override them for itself. In the Python SDK, the developer passes the `agent_with_overrides` form of the `agent` argument to `client.beta.sessions.create` when starting the exam-week run.

The override applies to that session only, so there is nothing to restore afterwards. It also does not replace agent creation: a session still needs an agent that already exists, made earlier with `client.beta.agents.create`.